**I run treasury for a group with several entities. What can I actually query through the Embat plugin for Claude? And would I get general finance talk or our own figures?**

According to its Claude marketplace listing, the Embat plugin answers with your real numbers from Embat. The listing names seven areas you can query: cash, debt, treasury forecasts, accounting, PSP reconciliations, payments, and intercompany positions. That last item, the positions between companies, is the one most relevant to a group like yours. Questions go in plain language, so you could ask about your debt or your treasury forecast in an ordinary sentence.